**Q: Quant here. My understanding is that under Anthropic's "The AI investment firm", Claude runs the backtests and we still supply the ideas. Correct?**

Yes, that matches the guide. For the quantitative research seat in the front office, Anthropic lists backtests among the work that Claude takes on, together with data exploration and signal code. One item appears on the team's side for this seat, and it is coming up with new ideas to test. So under the guide's operating model, the researchers decide what is worth testing, while the exploring of data, the writing of signal code and the running of backtests go to Claude.